**Q: What's the input shape for `PostToolBatch` in Claude Code?**

A `PostToolBatch` hook, which runs once after all tool calls in a batch resolve, receives the common hook input fields plus `tool_calls`. That array has one entry for every call in the batch, with `tool_name`, `tool_input`, `tool_use_id`, and `tool_response`. An excerpt showing one entry:

```json
{
  "hook_event_name": "PostToolBatch",
  "tool_calls": [
    {
      "tool_name": "Read",
      "tool_input": {"file_path": "/.../ledger/accounts.py"},
      "tool_use_id": "toolu_01...",
      "tool_response": "1\tfrom __future__ import annotations\n2\t..."
    }
  ]
}
```

Each `tool_response` holds the content of that call's `tool_result` block. The value is either a serialized string or an array of content blocks, so your handler should accept both forms.